**My deploy script wraps the plugin upload in "try three times on any failure." A colleague flagged it in review. What's the harm?**

Duplicates that you cannot clean up. In the Plugins API, a failed call to Create a plugin or Create a version may still have stored your files, and no endpoint accepts an `Idempotency-Key`, so the server has no key by which to recognize a repeat. A blind resend can therefore leave the plugin with two versions that hold the same files. A single version cannot be deleted, so the extra one stays.

Replace the loop with a decision based on the response. Read the status and `error_code` first, work out whether the upload was stored, and send it again only after that.